**I already use Claude in a browser tab. What would the desktop app add?**

Three things stand out in the Claude desktop app. First, it is always accessible from your dock. Second, it includes quick entry, which gives you instant access to Claude from anywhere in your system. Third, it offers desktop extensions, which connect Claude with your local tools and files. Those extensions are installed locally and provide access to local file systems, browsers, and native applications. Switching does not mean starting over, because conversations, projects, memory, and preferences sync across devices when you are signed in. The desktop app is available on all plan types, though some features require a paid plan.